**Surely Claude can look at the returned file IDs and notice when an export from code execution is missing?**

It can't, because the result's `content` list, which holds the `file_id` entries, is never passed to Claude. The code execution tool's description does instruct Claude to share files by copying them into `$OUTPUT_DIR`, the per-command directory whose top-level files are captured. To give Claude evidence that the copy worked, have it print the directory.

When your application relies on getting a file, write the prompt so that Claude copies the file and lists the directory within a single command:

```bash
python /tmp/make_report.py && cp /tmp/report.pdf "$OUTPUT_DIR/" && ls "$OUTPUT_DIR"
```

The `ls` output confirms the capture. Keep it in the same command, since each `bash_code_execution` call gets a fresh, empty `$OUTPUT_DIR`.